Each time he starts a test run, the developer of a podcast show-notes generator lists his agents, hunts for the right one and pastes its identifier by hand. He knows the agent's name, so the lookup can be scripted.

On self-hosted Claude Managed Agents, the `ant` CLI can filter the agent list by name and output the ID. For an agent called Quickstart agent, the command is:

```bash
AGENT_ID=$(ant beta:agents list --format raw \
  --transform 'data.#(name=="Quickstart agent").id' --raw-output)
```

The text inside the double quotes matches the `name` in the agent's Markdown file, so he swaps in his own agent's name. Afterward, `"$AGENT_ID"` is ready for the `--agent` flag of `ant beta:sessions create`. He runs it in the terminal where `ANTHROPIC_BASE_URL` and `ANTHROPIC_API_KEY` point at his server.